**Support thread: reusing our Claude beta settings on Amazon Bedrock**

**From the developer.** We keep one table of Claude beta names, the identifiers that switch on experimental features, and we build our HTTP requests by hand. It was written for the Claude API. We now plan to call Claude through Amazon Bedrock too, including memory store endpoints on Claude Managed Agents for Amazon Bedrock. Do we need a second table with Bedrock spellings?

**Reply.** The spellings stay as they are. A beta has the same name on every platform that accepts it. Acceptance is what varies: not every platform accepts every beta, so add a column recording which platforms take each one.

**From the developer.** Good. Then our function that sets the `anthropic-beta` header can be reused everywhere on Bedrock?

**Reply.** Only for one of the two APIs. Claude in Amazon Bedrock, which uses `bedrock-mantle` endpoints, takes beta names in the `anthropic-beta` header. The InvokeModel API does not read them from a header. For InvokeModel, put them in the request body, in an array called `anthropic_beta` with one name per element:

```json
"anthropic_beta": ["feature1", "feature2"]
```

**From the developer.** And memory stores? Our table lists `agent-memory-2026-07-22` for them.

**Reply.** That entry is right for memory store endpoints on the Claude API. On Claude Managed Agents for Amazon Bedrock, memory store endpoints take a different beta header:

```http
anthropic-beta: managed-agents-2026-04-01
```

Your memory store row therefore needs two values, chosen by platform: `agent-memory-2026-07-22` for the Claude API and `managed-agents-2026-04-01` for Claude Managed Agents for Amazon Bedrock.